**Mouse and keys for reading changes in Claude Code**

To jump to one file's changes, click its row and its hunks move to the top. Each wheel tick scrolls the hunks by three rows under a fixed header, file list and toggles; over a list that has outgrown its eight rows, a tick advances one file. From the keyboard, `ctrl+up`/`ctrl+down` or `opt+up`/`opt+down` scroll that list, while the chord `ctrl+x b` steps to the next comparison base. These controls belong to the pane that `/diff` opens in Claude Code, provided by the built-in `diff` mod.